Payroll cost, overall business health, overdue invoice reminders, estimates and invoices built from email, peer benchmarking and small-business financing are six QuickBooks jobs that each have a skill in one Claude marketplace plugin. In the same order, the skills are analyze-payroll-cost, business-health-check, chase-overdue-invoices, email-to-estimate-invoice, industry-benchmark and lending. All six are included in "[Retiring] Intuit QuickBooks", whose connector stops working in January 2027.